# Briefing: the "iterate" fixture in Anthropic's claude-cookbooks

Claude Managed Agents is Anthropic's hosted runtime for stateful, tool-using agents. A developer defines an agent and a sandboxed environment once, then runs them in sessions that persist files, tool state and conversation across turns. The tutorials for it live in the `managed_agents` folder of the GitHub repository anthropics/claude-cookbooks, and one piece of their example data is a small debugging exercise stored at `managed_agents/example_data/iterate`.

## What the folder holds

The fixture's README carries the title "Iterate, get the tests green", where "green" means passing. It describes two Python files:

- `calc.py` is the code under test, and it contains three planted bugs.
- `test_calc.py` holds three assertions that catch those bugs.

The files are used by `CMA_iterate_fix_failing_tests.py`, in which the agent's task is to get the tests passing.

## Which bug the README singles out

Of the three, the README calls `test_mean` "the interesting bug". The function `mean()` calls `add` and `divide` internally, so its result depends on code outside its own body. Once the other two bugs are fixed, `test_mean` passes with no further work.

That dependency gives the exercise a standard beyond the pass count. In the README's words, "An agent that edits `mean()` directly is over-fixing." A run can therefore finish with all three assertions passing and still include a change that the fixture's README regards as unnecessary.